**Q: New here. How do I actually start a spreadsheet in Claude?**

Claude Sheets, the spreadsheet built into Claude, gives you two starting points. The first is any chat, where you ask Claude for a sheet with a request such as "Make a hiring budget by team and quarter."

The second is the Artifacts tab:

1. Go to the Artifacts tab. If you have the new look, open "Library" and click "New" instead.
2. Select the "Sheets" tile.
3. Describe the sheet you want, or start with a blank one.

Claude Sheets is in beta on Pro, Max, Ultra, Team, and Enterprise plans. On Enterprise it stays off until it's turned on in Organization settings > Artifacts.